**In the Claude Code Telegram plugin, a group with an empty `allowFrom` blocks all members, I assume?**

It does the opposite. Inside a group entry of `~/.claude/channels/telegram/access.json`, the `allowFrom` array narrows which senders can trigger the bot, and leaving it empty lets any member do so. The group's `requireMention` setting still applies: with `requireMention: true`, a member has to mention the bot or reply to it. To limit a group to particular people, list their numeric Telegram user IDs:

```jsonc
"-1001654782309": {
  "requireMention": true,
  "allowFrom": ["412587349", "628194073"]
}
```

The equivalent command is `/telegram:access group add -1001654782309 --allow 412587349,628194073`. This per-group list is separate from the top-level `allowFrom`, which names the users allowed to DM the bot.